**formio-actions**

formio-actions is a skill in the Form.io plugin for Claude. The plugin's marketplace listing calls it a "deep reference for configuring Form.io actions." Actions are Form.io's server-side behavior layer, and they power email notifications, authentication, webhooks, role assignment and form-to-form saves. The skill is one part of the plugin's library, which is bundled with the Form.io MCP server.